Writing the startup program for a container that runs a newsletter-drafting agent, a Python developer gets stuck on the client. She assumes that it needs an API key and is looking for a way to put one in the image.

No key is needed. In a per-session sandbox on self-hosted Claude Managed Agents (beta), the Python SDK's worker authenticates with the work item's secret, which Anthropic issues for the session. The client is created without a credential:

```python
import asyncio
from anthropic import AsyncAnthropic
from anthropic.lib.environments import EnvironmentWorker


async def main() -> None:
    async with AsyncAnthropic() as client:
        worker = EnvironmentWorker(client, workdir="/workspace")
        await worker.handle_item()


asyncio.run(main())
```

Called with no arguments, `handle_item()` reads the `ANTHROPIC_*` variables that the launcher forwarded into the container and uses `ANTHROPIC_WORK_SECRET` to authenticate. Running on the secret alone requires Python SDK 1.5.0 or later.